**Worked Example: Fetching a Recording's Transcript Data Through the Zoom MCP Server**

Suppose a user asks for the transcript and playback link of a Zoom meeting that they recorded between March 1 and March 6, 2026. The zoom-mcp skill in the partner-built Zoom plugin (in Anthropic's knowledge-work-plugins repository) handles this with its recording-oriented retrieval path. That path is meant for transcript-capable resources, recording playback resources, and recording lookup by user or date range. It needs the scopes `cloud_recording:read:list_user_recordings` and `cloud_recording:read:content`.

The first call lists recordings by user and date. The skill's example sets `userId` to "me" and supplies a date range and a page size:

```text
recordings_list
  userId: "me"
  from: "2026-03-01"
  to: "2026-03-06"
  page_size: 50
```

Should this call fail with a missing scope, the fix is to add `cloud_recording:read:list_user_recordings`.

The second call fetches resources for the meeting that the user wants. Its `meetingId` accepts a meeting UUID or a recording ID:

```text
get_recording_resource
  meetingId: "MEETING_UUID_OR_RECORDING_ID"
```

A missing-scope failure at this step calls for `cloud_recording:read:content`.

The skill names the kinds of data that `get_recording_resource` is used for: transcript timelines, summary segments, next-step segments, playback URLs and recording metadata. Transcript timelines and playback URLs match what this user asked for.

One step may remain. If a returned recording resource contains a direct URL, the skill says to fetch it with the same bearer token, meaning the access token already used for the Zoom MCP calls. The URL is not public by default.